**The `permanent` shell function**

`permanent` reports an error that no retry can fix from a shell `spawn-runner` hook, the script that starts on-demand runners in Claude Code self-hosted environments (public beta on Team and Enterprise plans). You define it alongside an `EXIT` trap:

```bash
set -e
PERMANENT=; permanent() { printf '%s\n' "$*" >&2; PERMANENT=1; exit 2; }
trap 'rc=$?; [ "$rc" -eq 0 ] || [ -n "${PERMANENT:-}" ] || exit 1' EXIT
```

It is needed because the trap converts a bare `exit 2` or higher into exit 1. Pass the reason, as in `permanent "namespace claude-runners does not exist"`. Call it in the main shell, never inside `$( )`, `( )` or a pipe.